Outbound traffic at a regional newspaper passes through a company gateway, so months ago an engineer rebuilt the containers that link Claude to the story archive with that gateway's certificate inside. A newer release is out, and he assumes that upgrading will bring newer containers along automatically.

That assumption fails for the Claude Enterprise MCP tunnel stack when images were built for a forward proxy. An upgrade keeps whichever digests were pinned, so the deployment would still reference his old builds.

Before each upgrade, he repeats the procedure for adding the forward proxy's CA (certificate authority) to the images, and he builds on the new release. Only those five steps need repeating, and pinning the digests is part of them. With the new builds pinned, he can go ahead with the upgrade.